`ClaudeError.attestationFailed` reports an authentication failure for an app using App Attest, Apple's check that an installation is a genuine build. Otherwise the failure is `ClaudeError.missingCredential`. Claude for Foundation Models (beta Swift package, OS 27 betas) keeps the type of unmapped API errors, such as invalid requests and permission errors, non-public. A general `catch` receives them along with transport errors, and `localizedDescription` has the API's message.

```swift
do {
  let response = try await session.respond(to: prompt)
  print(response.content)
} catch ClaudeError.missingCredential {
  // Prompt for a Developer API key.
} catch {
  print(error.localizedDescription)
}
```